**A failed connection message that repeats the endpoint**

Imagine a driver that cannot reach its hosted browser and reports the failure by printing the address it tried. That message may expose a secret, since such an address can have a key inside it. When you write a driver for Claude's browser toolset (beta, in the Python and TypeScript SDKs), check three outputs: error text, tool results, and logs. All three should stay free of the browser provider's API key and of the session's connection URL.